**I'm new to PE modeling. When Claude fills in an LBO template with the lbo-model skill, what does it check to be sure things "balance"?**

Anthropic's lbo-model skill, in the model-builder plugin of its financial-services repository, has a verification checklist that asks for an exact match in any sections that must balance, such as Sources/Uses and Assets/Liabilities. The plug, meaning the one item that makes two totals agree, has to be calculated as the balancing figure.

If the model includes a balance sheet, it gets its own checks. Assets must equal Liabilities + Equity. Each period's beginning balances must equal the prior period's ending balances. All items must link to the appropriate schedules or roll-forwards. And the model must include a check row that shows zero.